**Local servers need no approval, but each new external site does**

In Claude Desktop's Code tab, Claude can use your local dev servers and project files in the Browser pane without site approval. External sites are treated differently, and approval is granted one site at a time. When the session is in any mode other than Auto or Bypass permissions, Claude waits for you before using an unapproved site. You can pick **Deny** or one of at most two allow options. The prompt that presents those choices is the permission card.